A response from Claude and an entry in the request history are different types in the Go SDK: `client.Messages.New` gives back a `Message`, while the `messages` slice is a `[]anthropic.MessageParam`. A hand-written tool loop has to bridge the two on every pass, because it stores Claude's reply before it handles the tool calls in that reply. A single method on the response performs the conversion, `resp.ToParam()`:

```go
messages = append(messages, resp.ToParam())
// stop-reason checks and tool execution come after this line
```